Before retiring some old credentials, a platform engineer named Jonas wants to see how much traffic each key still carries. His per-identity report shows a suspiciously small number for one key that he knows is busy.

The cause is attribution. On the Claude API's beta Get Token Usage By Dimension endpoint, `actor` resolves to a user or service account ahead of the API key, so traffic on that key appears under other identities. Grouping by the key itself avoids this:

```
GET /v1/organizations/analytics/usage?starting_at=2026-05-01T00:00:00Z&group_by[]=api_key_id
```

Here `group.api_key_id` is the tagged ID (`apikey_...`) of the API key that authenticated the requests, whichever identity `actor` resolves to. Usage that no API key authenticated has a null `api_key_id`. Jonas needs an API key with the `read:analytics` scope, or an Admin API key, to make the call.